**Q: I moved some Zoom Video SDK calls into a `std::thread` on Linux and now they return error 2. My guess is that the SDK only accepts calls from the main thread. True?**

True. All Zoom Video SDK API calls on Linux must be made from the GLib main thread, the thread running the GLib main loop. The Linux troubleshooting guide in the Zoom plugin, a partner-built Claude plugin in anthropics/knowledge-work-plugins, states that calling SDK methods from a `std::thread` or any other background thread returns `ZoomVideoSDKErrors_Internal_Error`, which is error code 2.

The guide's error table describes code 2, Internal_Error, as an SDK method called from the wrong thread. Its remedy is to schedule those calls with `g_idle_add()`, which queues work onto the GLib main loop.